An identity-automation vendor sells a connector that onboards employees into workplace tools. Its Anthropic integration already lists people and sends invitations for customers with Claude Console (Claude Platform) organizations. Now a customer on Claude Enterprise (claude.ai) has signed up, and the team is estimating a rewrite.

Much of the code can keep its paths. In the Admin API, the member endpoints (`/v1/organizations/users`) and invite endpoints (`/v1/organizations/invites`) are the same for both organization types. The Enterprise customer supplies its own kind of credential, an Enterprise Admin API key, and the connector has to handle the Claude Enterprise organization roles.

The new work lies in groups (`/v1/organizations/rbac_groups`) and custom roles (`/v1/organizations/rbac_roles`, read-only). Those endpoints exist only for Claude Enterprise, so the connector should offer them to Enterprise customers and leave them out for Claude Console customers.